**`incomplete_content` and `content` on an unfinished turn**

`incomplete_content` and `content` both matter when the Claude SDK's automatic resuming returns a Resumable Messages (beta) turn that hasn't finished. The SDK returns the turn as it is in two situations: the turn reached the limit you set, or it has no resumption token. An incomplete block then appears in `incomplete_content`. `content` can be empty, so code shouldn't assume that it holds a block.